To keep every hostname under one roof, an event-planning software team was about to build a forwarding hop from its product site to a shared login service on an unrelated domain. The product is a Linked billing app (Claude Platform OAuth, beta), and its non-local redirect URIs normally must sit on the homepage's domain or a subdomain.

Two exceptions can make the hop unnecessary. First, at publishing: if domains that the organization has already proven cover the homepage and every redirect URI that isn't local, the Claude Console skips **Prove your domain** and the URIs may be elsewhere. Second, once the app is live: after a change to the homepage or a redirect URI, callbacks can use other domains if the organization proves each one. That second path sends the app to review and limits new connections to test users until approval.